**Q: Is it true that Elastic uses Claude for threat detection in one of its security features?**

Yes. Elastic Attack Discovery uses Claude to analyze alerts in a customer's environment and identify threats, according to Elastic's listing in the Powered by Claude directory on claude.com. Elastic calls itself the "Search AI company" and offers a unified platform for search, observability and security that is built on Elasticsearch. The same listing says that more than half of the Fortune 500 rely on Elastic's solutions, which it describes as distributed, open and cloud-ready. Elastic is tagged in the directory under Cybersecurity and under Data and analytics.